**Exercise: three version numbers, one MCP tunnel release**

**Problem.** An engineer's notes on a Claude Enterprise MCP tunnel list `3.0.0`, `v1.0.0` and `v0.4.9`. A colleague asks which number names the release and what the other two mean.

**Solution.** The tunnel stack, the software deployed to run the tunnel, is released under its Helm chart version. The release is therefore 3.0.0, dated December 15, 2026. The remaining numbers are image versions, because each release has separate versions and digests (`sha256:` identifiers) for its chart, proxy image and tunnel client image.

In release 3.0.0 the numbers mapped to components as follows.

`3.0.0` belonged to the Helm chart, `tunnel`:

```text
sha256:0a37c8cdadc366611c92db24d0c13bb616484d036acf7454b1d275fe9d92aa17
```

`v1.0.0` belonged to the proxy image, `tunnel-gateway`:

```text
sha256:c146ff0fe686494319ef97252d598165e0ae04f75ab0be15b1639bb4db176593
```

`v0.4.9` belonged to the tunnel client image, `tunnel-client`:

```text
sha256:c2c8d7e0b49f5cd892d76e9912d87a7c543d929425637d7d2fa7a57d1444f94b
```

**Follow-up.** The colleague notices that the stack has a setup component and asks why the notes show no fourth number for it.

**Answer.** Release 3.0.0 ran the setup component from the proxy image. The `tunnel-gateway` entry at `v1.0.0`, with the digest that begins `sha256:c146ff0f`, covered both the proxy and setup.

**Second follow-up.** Asked in a ticket which release the tunnel runs, the engineer should write "3.0.0", the chart version. Writing `v1.0.0` or `v0.4.9` would name a single image instead.